**Six HR workflows that a user starts by name**

Six people operations tasks each have a workflow that the user triggers explicitly in Cowork or Claude Code. Offer letters go through `/draft-offer`, new hire plans through `/onboarding`, and reviews through `/performance-review`. Company policy questions use `/policy-lookup`, compensation data uses `/comp-analysis`, and workforce reports use `/people-report`. Together these make up the full set of slash commands in Anthropic's HR Plugin (`human-resources`).